The `web_fetch` tool in Claude Managed Agents follows the web fetch domain restrictions that your organization sets on the Capabilities page of the Claude Console. Each URL must pass two checks: the organization's list, and the `allowed_domains` or `blocked_domains` list on the agent's `web_fetch` tool. A URL reached by a redirect has to pass both as well.